After a planning meeting, Kenji has a whiteboard photo on his phone and a spreadsheet export from a colleague. His habit is to email both to himself, save them on his desktop, and then point Claude Code at them.

Claude Code Remote Control removes those steps. It connects the Claude mobile app or claude.ai/code to a Claude Code session running on his machine, and he can attach a photo or file from either place, with or without a caption.

The two attachments are handled differently. Claude sees the whiteboard photo directly as part of his message. For other files, such as the spreadsheet export, Claude Code downloads the file to his machine and passes it to Claude as an `@` file reference. Since the session is local, his desktop needs to be on with the `claude` process still running.